**Q: Where do I actually put a rule that disables the Explore subagent in Claude Code? Is it settings only?**

There are two places for an `Agent` deny rule, the kind of rule that stops Claude from starting a subagent with the Agent tool. You can add it to the `deny` array in your settings, or you can pass it on the command line with the `--disallowedTools` CLI flag.

In settings, denying the Explore subagent looks like this:

```json
{
  "permissions": {
    "deny": ["Agent(Explore)"]
  }
}
```

On the command line, pass the same `Agent(Explore)` rule with `--disallowedTools`. Both places also accept a bare `Agent` rule, which covers the built-in subagents and your custom ones.